Anthropic's Founder's Playbook for building an AI-native startup advises founders in the Launch stage, the phase after the MVP when early traction has to become repeatable growth, to run a structured audit of their operational load with Claude Cowork. The audit documents three things: every recurring task, every decision that lands on the founder's desk, and every workflow that only happens because the founder personally remembers to do it. The playbook's reasoning is that building systems to free founder attention requires knowing exactly where that attention is going.